Making auto the default permission policy for the built-in agent toolset of a Claude Managed Agents agent happens at the toolset level when the agent is defined. A Go program using the beta types does it by choosing a union variant and giving it a pointer to an empty struct:

```go
DefaultConfig: anthropic.BetaManagedAgentsAgentToolsetDefaultConfigParams{
    PermissionPolicy: anthropic.BetaManagedAgentsAgentToolsetDefaultConfigParamsPermissionPolicyUnion{
        OfAuto: &anthropic.BetaManagedAgentsAutoPolicyParam{},
    },
},
```

This block sits inside `BetaManagedAgentsAgentToolset20260401Params`, so the path of names runs from `DefaultConfig` to `PermissionPolicy` to `OfAuto`.